A freelance developer, Jonas, keeps current to-do notes in one folder and old ones in a folder with a similar name. He wants his lookup to cover only the current folder and fears the archive will slip in.

In the Anthropic Terraform provider (public beta), the `find_one_by` attribute of the `anthropic_beta_memory` data source has a `path_prefix` field that returns only memories, text documents in a memory store, whose path starts with the prefix. It matches whole segments, so `/notes/` matches `/notes/todo.md` but not `/notes-archive/todo.md`. The prefix must end with `/`, and omitting it lists the whole store. The value appears in request URLs, so it must not include secrets or personally identifiable information.

```hcl
data "anthropic_beta_memory" "todo" {
  memory_store_id = "memstore_..."
  find_one_by = {
    path_prefix = "/notes/"
  }
}
```